Before letting her department use an AI drafting tool, general counsel Elena asks one thing: will her lawyers see a reply before anyone is prompted to send it?

For the `/legal-response` skill in Anthropic's Legal Productivity Plugin, which generates replies to common legal inquiries from configured templates, the instruction to Claude is explicit: "Always present the draft response for user review before suggesting it be sent". The order is fixed. Claude shows the draft first, and any suggestion of sending comes only afterward. The word "always" makes no exception by inquiry type, so an NDA request and a subpoena response are treated alike on this point.

The rule fits the skill's own warning that it assists with legal workflows but does not provide legal advice, and that qualified legal professionals should review generated responses before they are sent, especially for regulated communications.